**One extra line turns a plain HTTP request into a beta request**

A hand-built `POST /v1/messages` call to the Claude API normally carries `Authorization: Bearer YOUR_API_KEY`, `anthropic-version: 2026-10-21` and `content-type: application/json`. Reaching a beta feature, meaning an experimental one that is not yet part of the standard API, takes one more header. First look up the exact beta name, which each feature's documentation gives. Then send that name, in place of the placeholder below, as the value of the `anthropic-beta` header:

```http
anthropic-beta: BETA_FEATURE_NAME
```